SEP-1024, created 2025-07-22 and now Final, requires consent dialogs in Model Context Protocol (MCP) clients that support one-click local server installation, and it names three residual risks that survive this control. User override means that users may approve malicious commands despite warnings. Sophisticated obfuscation means that advanced attackers may craft commands that appear legitimate. Implementation gaps means that clients may implement the controls incorrectly. The proposal is a historical record of the accepted design, and the current MCP specification is authoritative.